Graphing Calculator, a plugin in the Claude marketplace for drawing graphs of typed formulas, lists two items under "What's included". One is "Pagespool for gnuplot", which the listing describes as connecting to api.pagespool.com. The other is named graphing-calculator, written in lowercase with a hyphen, and is described as being for use when someone wants the graph of a formula.